**`us.anthropic.`: the default Bedrock prefix**

`us.anthropic.` is what a self-hosted Claude Managed Agents server puts in front of each model ID under `inference.provider: bedrock`, unless told otherwise. An agent's `claude-opus-5-6` becomes `us.anthropic.claude-opus-5-6`, which names a cross-region inference profile on Amazon Bedrock. Another family of profiles is selected with `inference.model_id_prefix`:

```yaml
inference:
  provider: bedrock
  region: us-east-1
  model_id_prefix: global.anthropic.
```